`BetaManagedAgentsCacheCreationUsage` and `BetaManagedAgentsServerToolUsage` are two usage objects in the beta Sessions API for Claude Managed Agents. The first reports the tokens used for prompt-cache creation, broken down by cache lifetime. The second reports a cumulative count of the invocations of server-executed tools, broken down by tool. One measures tokens and the other counts calls.